**Claude says our channel is shared across workspaces, but it only shows up in one workspace's sidebar. Isn't that a bug? We're on Enterprise Grid.**

The sidebar isn't what decides it. For Claude Tag, a Slack channel created at the Enterprise Grid organization level, rather than inside a single workspace, counts as shared across workspaces even when it appears in only one workspace's sidebar. Such a channel looks like an ordinary single-workspace channel and can still trigger the shared-channel messages.

Claude checks every channel for guests and for cross-workspace sharing before replying. Several of the resulting messages read similarly but have different causes and fixes, so match the exact text Claude posted before you change a setting.